**Keeping Prometheus scrapes of the orchestrator working**

A Prometheus server on a different pod or host reaches the orchestrator of a Claude Code self-hosted environment (public beta, Team and Enterprise plans) over the network, so it needs the health port to stay reachable there. In that layout, restrict who can connect to the port with your own network controls and keep the orchestrator's default binding. Moving `/healthz` and `/metrics` to loopback would cut off Prometheus and every other network client of the port, which is why each client needs review first. The flag to leave unset in this case is `--health-host 127.0.0.1`.